At a research network operator, some internal data servers have only IPv6 addresses. Analysts' laptops reach them without trouble, but Claude's tools in Cowork can't. Ingrid administers the organization's third-party (3P) deployment of Claude Desktop and has been asked to close the gap.

The setting she needs is `coworkVmIpv6Enabled`, which Claude Desktop v1.52386.0 (2026-09-10) added for 3P deployments. It gives the Cowork workspace VM, the virtual machine that Cowork uses as its workspace, an IPv6 address and route. The agent's tools can then reach IPv6-only hosts through the device's own IPv6 connectivity. The setting works on macOS and Windows and is off by default, so Ingrid has to turn it on. It doesn't widen access by itself: `coworkEgressAllowedHosts` still decides which hostnames the tools may reach, so the data servers must be allowed there too.